An industry analyst is writing a briefing on meeting tools. He has seen a figure of 50 million meetings attached to one company and needs to know which model did that work before he cites it.

The figure belongs to Otter, the AI Meeting Assistant. Anthropic's case study on Otter reports that, the year before the case study, Otter announced it had used its own model to summarize over 50 million meetings. The analyst should therefore attribute that announced number to Otter's own model.

Claude's role is stated separately. The case study says that now, with the help of Claude, Otter can extract more valuable insights from the millions of meetings it processes every day. An accurate briefing keeps the two claims apart and credits the 50 million announcement to Otter.